IFS Nexus Black builds AI-powered software for companies in manufacturing, field service, energy, aerospace and defense. It pairs AI specialists with the industrial knowledge of IFS, a global software company whose four decades of experience span manufacturing, energy, utilities, telecoms, construction and engineering, aerospace and defense. Anthropic's customer story describes its customers' industries as ones where keeping planes in the air, power grids running and factory lines moving isn't negotiable.